Bags in a coffee roaster's online shop are tagged `light`, `medium` or `dark` by Claude. The filter page breaks when one tag arrives as `Dark`, and the developer reaches for a debugging checklist a friend wrote for `claude-opus-5-6`. The shop, however, runs `claude-opus-5-5`.

The model version matters here. The tags come from structured outputs on the Claude API, with the allowed roasts defined as an enum, a fixed list of values in the schema. Some structured outputs problems have different causes on Claude 5.5 and earlier models, and enum values with different capitalization are one example.

Diagnosis should begin by confirming which model served the request. Since `claude-opus-5-5` falls in that earlier group, the developer should follow Claude Platform's guidance for Claude 5.5 and earlier instead of assuming the friend's checklist carries over.